The model catalog fetch in Claude Desktop 3P depends on the app version when the Enterprise Admin Console manages the app. In Claude Desktop 20.10192.0 or later, the app fetches the model catalog from Anthropic, and administrators can't turn the fetch off or use a mirror. Before Claude Desktop 20.10192.0, an app managed from the console never fetches the catalog.